**Q: My understanding was that a gateway which rejects streaming would only break big responses, and small turns would get through. Is that how self-hosted Claude Managed Agents behaves?**

No. When a model gateway refuses streamed calls, every turn on a self-hosted Claude Managed Agents server fails while streaming is on, whatever the length of the reply. The problem that hits only long streamed replies is a different one: buffering in the gateway.

For a gateway that refuses streamed calls, try first to make it accept them. If you can't, turn off streaming. That means raising the read timeouts of the gateway and its proxies to match `limits.model_call_timeout`, using the `gateway` provider, and setting `inference.gateway.streaming` to `false`.